Sales reps on live calls glance at a sidebar that drafts answers to customer objections. The drafts come from Claude Opus 5.5, and the reps like them, but they complain that the conversation has moved on by the time the text finishes appearing. The developer has already shortened prompts and does not want to swap models.

Fast mode addresses this need. It delivers faster output from Claude Opus 5.5, so the sidebar stays on the model the reps already trust.

The trade-off is cost, because fast mode comes at premium pricing. The standard Claude Opus 5.5 rates of $4 per million input tokens and $20 per million output tokens are therefore not the right basis for budgeting it. A sensible split is to pay the premium for the live sidebar and leave the end-of-day call recaps, where speed matters little, at standard pricing.